A custom tool such as `get_weather` is described to Claude with a `name`, a `description` and an `input_schema`. Giving Claude Opus 5.6 web access in Anthropic's streaming example for the Messages API uses neither a description nor a schema. The entry sets `max_uses` to 5, carries the name `web_search`, and identifies itself with the type string `web_search_20250305`. Those three keys make up the whole web search tool definition in that example, shown here in Python:

```python
{"type": "web_search_20250305", "name": "web_search", "max_uses": 5}
```